A name like `ToolTextEditor20250728Param` shows the pattern for Anthropic-defined tools in the Anthropic Go SDK: the tool, a version suffix, then `Param`. Each such struct is wrapped in `ToolUnionParam` through the matching `Of*` field. Its `Name` and `Type` fields are `constant.*` types whose zero value marshals correctly, which is why an empty `{}` literal works. The tool-search params are the exception, since their `Type` must be set.

```go
Tools: []anthropic.ToolUnionParam{
    {OfTextEditor20250728: &anthropic.ToolTextEditor20250728Param{}},
},
```